A surveyor's field app loses its connection in a valley for ten minutes. When the signal returns, the app reopens the event stream and handles only what is new. The agent's request for a boundary measurement, made during the gap, never gets a reply.

The app uses Claude Managed Agents (beta, header `managed-agents-2026-04-01`) with async tools, which let the agent keep working while tool calls run. A call keeps waiting until it has a result, so a reconnecting client must not skip earlier events. It has to answer the calls that the agent made while it was away.

Bad signal isn't the only cause, since the server can end a stream with no error after several minutes with no event. To recover without running a call twice, the app records each call's ID before starting it, and its result before sending it, in storage that outlives the client.